A release engineer's pipeline published a new version of a Claude skill on nearly every build, about 1,400 in all. After the skill was deleted together with its versions, her tally script reported exactly 1,000 removed, and she assumed 400 had been left behind.

Her script counted the wrong field of the `claude_skill_deleted` activity in the Compliance API feed, `GET /v1/compliance/activities`. When a deletion removes a skill's versions in the same request, `versions_deleted` gives the exact count. The `deleted_version_ids` array lists at most the newest 1000 IDs. Whenever `versions_deleted` exceeds the array's length, the list is truncated.

```python
ids = activity.get("deleted_version_ids") or []
count = activity.get("versions_deleted")
truncated = count is not None and count > len(ids)
```

This Python check on the parsed JSON allows for both fields being optional and for `versions_deleted` being `null`. Skills working as plugins log `claude_plugin_deleted` instead.